`chatLoop()` is the interactive loop of the Kotlin client in the Model Context Protocol (MCP) "Build an MCP client" tutorial. It is a `suspend` function that prints a `Query:` prompt, reads one line with `readlnOrNull()`, and passes that line to `processQuery`, the function that sends the query to Claude and runs tool calls. The loop ends at end of input or when the trimmed, lowercased line equals `quit`. An exception from `processQuery` is caught and printed, and the loop asks for the next query.

```kotlin
suspend fun chatLoop() {
    println("\nMCP Client Started!")
    println("Type your queries or 'quit' to exit.")

    while (true) {
        print("\nQuery: ")
        val message = readlnOrNull() ?: break
        if (message.trim().lowercase() == "quit") break

        try {
            val response = processQuery(message)
            println("\n$response")
        } catch (e: Exception) {
            println("\nError: ${e.message}")
        }
    }
}
```